An administrator at a university lab scripts how an add-on gets installed in the lab's Anthropic organization. Her Go script must change one of those settings at the start of term and clear it at the end.

The Anthropic Go SDK does this with `client.Organization.Plugins.InstallationSettings`, which handles a plugin's installation settings. `Update` sends POST and returns `*anthropic.PluginInstallationSetting`. `Remove` sends DELETE and returns `*anthropic.DeletedPluginInstallationSetting`. Both use the path /v1/organizations/plugins/{plugin_id}/installation_settings/{target}.

```go
// params is an anthropic.OrganizationPluginInstallationSettingUpdateParams
setting, err := client.Organization.Plugins.InstallationSettings.Update(ctx, target, params)

// body is an anthropic.OrganizationPluginInstallationSettingRemoveParams
removed, err := client.Organization.Plugins.InstallationSettings.Remove(ctx, target, body)
```

The positional string in each call is the target, the last segment of the path, and not the plugin ID.